**Q: Now that there are authorized resellers, businesses in Japan and Korea have to buy Claude through one of them, don't they?**

No. Anthropic presented the reseller program of the Claude Partner Network as more choice for businesses and partners, and the other purchasing routes remain. Businesses can still buy Claude directly from Anthropic, or through Amazon Bedrock, Google Cloud and Microsoft Foundry. Buying from a reseller, a partner that sells Claude and holds the commercial relationship, is an additional option with one contract and one invoice in local currency. For partners, Anthropic said, reselling adds another way to serve their customers.